Community Moderator is a dedicated role in the Model Context Protocol (MCP) project, defined by SEP-2148 (MCP Contributor Ladder, created 2026-01-15, status Final). It focuses on moderation and Code of Conduct enforcement and not on technical contribution. Candidates need Member status at minimum, demonstrated good judgment and composure in community interactions, an understanding of the MCP Code of Conduct and community guidelines, and the ability to handle sensitive situations with discretion and fairness. A Core Maintainer or Lead Maintainer must sponsor them.